**Clearing the credential-minting checkbox in Claude Tag**

The **Block requests that mint new credentials** checkbox decides whether a Claude Tag federated Google Cloud identity can reach the Google services that the block refuses, such as Secret Manager or Cloud KMS. If Claude needs one of them, remove the identity in the **Cloud roles** table and connect it again with the checkbox cleared. From then on, rely on IAM alone to limit what the identity can do.